**Q: I'm new to the Anthropic Terraform provider. What does `anthropic_beta_memory_store` actually create?**

It manages a `memory_store`, which is a named container for agent memories. Each store is scoped to a workspace. An agent gets access to it when you attach the store to a session through the session's `resources[]`. Attaching mounts the store as a directory, and the agent can both read from and write to that directory.

The resource belongs to the Anthropic Terraform provider (`anthropics/anthropic`), which manages your Anthropic organization and your Claude Managed Agents resources as code. The provider is in public beta, so there may be breaking changes that require updates to your configuration.